**A coworker says we have to migrate to one of the logo'd vendors before we can trace our Anthropic SDK calls. We'd hate to move. Is he right?**

No, as long as your current platform accepts the OpenTelemetry Protocol (OTLP). Anthropic's tracing partners are a set of named options, and OpenTelemetry traces from the Claude API and the Anthropic SDK can go to any platform that takes OTLP, partner or not. Confirm that your tool ingests OTLP, then pick a setup. SDK tracing is configured in code by registering a tracer provider and needs no special permission. API tracing means adding a destination in the Claude Console or with the Admin API, which requires Admin permission. You can also run both, which puts a request's SDK and API spans in one trace.